**How much to say when a delivery fails**

To help users debug, Liam wants his Model Context Protocol (MCP) server to report exactly what a callback address returned when a notification failed, including the status line, headers and response body.

The MCP Events Extension (SEP-3415, created 2026-10-05, status Final) rules this out for webhook mode. The `deliveryStatus.lastError` field holds a fixed category string only. It never contains raw endpoint bodies, headers or status lines.

The threat is a response oracle: because clients supply the callback URL, detailed errors would let someone probe internal services by reading what the server reports back. Liam should reduce each failure to its category string before putting it in `deliveryStatus.lastError`. Client developers reading that field should expect a category and should not try to parse an HTTP response out of it.